Adam Ward's weekly digest for account executives at Anthropic began with a stated goal and sample templates. He told Claude he wanted a weekly Slack message to each rep on what's happening in marketing and how it would help their customers. He then wrote a fake weekly update for Claude to work towards, opening with a "top three things for the week" list of action items. A separate template covered manager roll-ups, which summarize a whole team.